A craft brewery tags customer reviews in two ways: a nightly batch on the Claude API, and a live widget that goes through OpenAI SDK compatibility. Both use structured outputs with a model later than Claude 5.5, and both sometimes deliver broken JSON under an innocent-looking label. The underlying event is `schema_enforcement_failed`, the stop reason for the rare response that doesn't match its schema, and each interface labels it differently.

In batch results, the result type is `succeeded`, so that type is no proof the JSON is usable. Through OpenAI SDK compatibility, `finish_reason` is `length`, the same value returned at the token limit. The widget can't tell the two causes apart from that field, so a `length` reply isn't necessarily a sign that the limit was too low, and it shouldn't be parsed.